**What happens if I ask investigation-query about something nobody has recorded in the log yet?**

Claude is told to say so explicitly. Under the `investigation-query` skill in Anthropic's Employment Counsel Plugin (employment-legal, in the claude-for-legal repository), when the investigation log contains nothing relevant to the question, the answer should take this form: "I have not seen any information on [topic] in this investigation log ([N] entries reviewed)". The `[topic]` placeholder is the subject you asked about, and `[N]` is the number of entries reviewed. The skill also instructs Claude to offer to flag the missing topic as a gap. The templates for gap flagging are in the `internal-investigation` reference skill.